**Reading the dates in web tool version names**

*Our codebase has `web_search_20250305` in one service, `web_search_20260209` in another and `web_search_20260318` in a third. Which of these Claude API tools filter results?*

The second and third do. Dynamic filtering, in which Claude writes and executes code to filter search results before they reach the context window, begins with `web_search_20260209` and `web_fetch_20260209` and is built into the later versions, `web_search_20260318` among them. It is for Claude 4.6 and later models, Fable and Mythos included. The service on `web_search_20250305` is using the previous web search version, which remains available and has no dynamic filtering. To get the filtering there, move it to `web_search_20260209` or later.